**Q: For the Anthropic Terraform provider on Google Cloud, a Google access token goes in `auth_token`, yes?**

A: Yes. The `auth_token` argument is sensitive, and what it holds depends on `platform`. It is a Google access token when `platform` is `google_cloud`, an API key when `platform` is `aws`, and otherwise a bearer token. The `ANTHROPIC_AUTH_TOKEN` environment variable can also set it when `platform` is `anthropic`. On `bedrock`, the value for Amazon Bedrock, `auth_token` isn't available at all. It conflicts with `api_key` and `profile`, so a provider block that sets `auth_token` should set neither of them.